Claude Haiku 5.5 has these zero-shot scores on the Global-MMLU multilingual benchmark, each given as a percentage of its own English score:

| Language | Score |
| --- | --- |
| Spanish, Portuguese (Brazil) | 98.1% |
| Italian, French, Chinese (Simplified) | 97.7% |
| German, Japanese | 97.4% |
| Indonesian | 97.1% |
| Korean | 97.0% |
| Arabic, Hindi | 96.6% |
| Bengali | 95.4% |
| Swahili | 94.0% |
| Yoruba | 87.0% |

The values compare languages inside Haiku 5.5 and do not place it above or below other models.